A support engineer is helping a user whose request to an approved hostname keeps failing with a 403. The host is on the allow list, and the log line mentions a kind of address without giving its number.

This is how Anthropic Sandbox Runtime (srt) refuses a connection when no address survives its resolved-address check, the step in which the proxy resolves an allowed hostname and drops addresses in a denied set. The refusal looks like any other policy denial. HTTP and CONNECT get `403` with `X-Proxy-Error: blocked-by-sandbox-runtime` and the reason in the body and, for a CONNECT, as the status phrase. SOCKS gets "connection not allowed by ruleset".

The violation store records a line such as:

```
deny network-outbound host:port (resolved to a loopback address)
```

It names the class of address, such as loopback, link-local or cloud metadata. Only the debug log carries the address itself.